**Create connect token** appears under **Connect tokens** on an MCP tunnel's page in claude.ai. A Claude Enterprise Owner clicks it, enters a name, and selects a lifetime under **Expires in**. The token is displayed one time only, so the Owner copies it then and records its expiry date for tracking. Handle it carefully: any tunnel client that connects with this token can receive any request for the tunnel.